**Messages from `/terminal-setup` in Claude Code**

`/terminal-setup`, the Claude Code command that installs a Shift+Enter newline keybinding in terminals such as VS Code's, reports what it did. The first run prints a confirmation such as:

```
Installed VSCode terminal Shift+Enter key binding
```

The command leaves existing bindings in place. When it makes no change, you see a message like this one:

```
VSCode terminal Shift+Enter key binding already configured
```